An economist at an asset manager has a briefing due on Friday and loses most mornings hunting for the right economic figures before any thinking can start. She already works in Claude and wonders whether the data could come to her there, without a separate search somewhere else.

Macrobond Assist addresses this. It is a listing in the Claude plugin marketplace, found at claude.com/marketplace/plugins/macrobond-ai-datafeed-mcp. According to the listing, it connects Claude to 290M+ licensed macroeconomic time series, meaning sequences of economic measurements recorded over time. The listing says this connection enables trusted data discovery, retrieval and analysis directly from AI workflows, which covers the three steps she needs: locating a series, pulling it in and working with it.

To get started, she opens the Macrobond Assist page in the marketplace and selects "Add to Claude", a link that opens in a new tab.